**Q: Do Access Transparency records include Claude Science?**

They don't. Access Transparency records don't cover the Claude apps, and Claude Science is one of those apps, so your organization won't find Claude Science there.

Limits on Anthropic's access still apply to retained content from the Claude Science desktop app. Human review of model-call logs (the retained requests to Claude), published skills, or Compliance API transcripts requires a specific reason, such as a security incident or a legal obligation. Access is restricted to personnel whose role requires it and is logged, as the Data Processing Addendum describes.